Member sign-ins and group changes can be absent from the recorded activity of a Claude Console organization that has Enterprise Frontier Safeguards and is linked under a Claude Enterprise parent. Those activities belong to the parent, and they aren't recorded as long as the parent's Compliance API is off. Enabling the Compliance API on the parent has two effects: all linked organizations begin recording activity, and a parent-organization key gains read access to the safeguarded organization's activities, older ones as well as new ones.